# Five wrong assumptions about customer keys and linked workspaces in EFS

Companies that resell Claude-based products on Claude Platform can give a customer its own bucket, key and workspace under Enterprise Frontier Safeguards (EFS), which is in beta. Each assumption below is mistaken.

**"A customer-held bucket requires a customer-held key."** Both key steps are optional: sending the setup instructions and adding the key. The customer's key is also separate from the bucket's key, so the two are not interchangeable.

**"Adding the key later will protect what's already stored."** Coverage begins when the key takes effect. Data written before that moment falls outside it.

**"A customer with its own Anthropic organization should use its own ID."** The customer enters the platform company's organization ID each time the cloud's customer-managed key (CMEK) guide asks for one, whether or not the customer has an organization too. The same substitution applies to support: where the guide says to contact Anthropic, the customer goes to the company that sent the instructions.

**"An idle linked workspace can be reassigned."** A linked workspace is one created for a single customer's user profile, and that customer can be neither changed nor removed. If a second customer's traffic uses the same workspace and user profile, that second customer's safety data is delivered to the first customer's bucket and key.

**"Cleaning up the workspace clears the key."** Attaching a key is permanent. A platform company can archive the workspace and delete the user profile, and it still has no way to delete Anthropic's record of the key.